**I changed a self-hosted Agent Proxy variable with `systemctl edit` on our VM, restarted, and the old value is still in effect. What did I miss?**

See whether an `EnvironmentFile=` file sets the same variable. Such a file overrides every `Environment=` line, so in that case the edit belongs in the file. Otherwise, run `sudo systemctl edit agent-proxy`, put the variable's whole value in an `Environment=` line beneath a `[Service]` line, and restart the proxy:

```
[Service]
Environment=SELF_HOSTED_AGENT_PROXY_LOG_LEVEL=debug
```

That line takes precedence over the same variable in the service file. The `debug` level in this example should stay on only while you investigate a problem.